**Asking Claude for bare SQL**

When a program will execute Claude's reply directly as SQL, the reply should contain the query alone, with no explanation or Markdown around it. The Claude Cookbook SQL notebook asks for exactly that, placing the table schema at the top of the message and the natural language question at the bottom, with the output rules between them. Because a fence can still appear in the `claude-opus-5-5` response, the notebook's Python code also strips one afterward. The wording lives in the f-string named `prompt`:

```python
prompt = f"""Here is the schema for a database:
{schema}
Given this schema, can you output a SQL query to answer the following question? Only output the SQL query and nothing else. Do not wrap it in a code block.
Question: {query}
"""
```